# Questions and Answers: How Anthropic's Crawlers Conduct Themselves

Anthropic accesses web content through three named bots: ClaudeBot, Claude-User and Claude-SearchBot. It has stated principles for how they collect data, and these answers cover what a website owner can expect.

**Do the bots obey robots.txt?**
They do. The robots.txt file holds a site's directives for crawlers, and all three of Anthropic's bots honor the industry standard directives in it. This is how they respect a "do not crawl" signal.

**What happens when a bot meets a CAPTCHA?**
Anthropic will not attempt to bypass a CAPTCHA on a site it crawls. CAPTCHAs are one example of a broader commitment that its bots respect anti-circumvention technologies.

**Could the crawling disrupt a site?**
Minimal disruption is the aim. Anthropic's principle is that crawling should not be intrusive or disruptive, and it pursues this in two ways. It is thoughtful about the speed at which it crawls the same domains, and it respects Crawl-delay, a non-standard robots.txt extension for limiting crawling activity, where appropriate.

**What can an owner do if a bot seems to break these principles?**
Anyone who believes the bots may be malfunctioning can contact Anthropic by email, and the same route is open for further questions about them.

**Does it matter which address the email comes from?**
It matters for verification. Anthropic asks that the sender's email address include the domain being discussed. Reports sent from an unrelated address are difficult to verify.